Renaming a Claude Team or Enterprise team after a rebrand

Priya's design studio changed its name from Northlight Creative to Halden Studio last month. Everyone has new email signatures, but the shared Claude workspace still carries the old name, and a junior designer asked whether they would have to start over with a fresh account.

They don't need to. On a Claude Team or Enterprise plan, the team name is an editable setting, and Owners can update it. Priya is an Owner of the studio's plan, so she makes the change herself:

1. Go to Organization settings > Organization.
2. Click "Update" under the current team name.
3. Type the new name, "Halden Studio."
4. Click "Save."

A colleague without the Owner role who spots an outdated team name should pass the request to one of the plan's Owners.